**Where VS Code reads `claudeCode.initialPermissionMode`**

`claudeCode.initialPermissionMode`, the setting that determines the permission mode new Claude Code conversations start in, has a scope rule. With version 2.1.225 or later of the Claude Code VS Code extension, VS Code takes the value from your user settings and disregards any workspace value. For a window connected to WSL, SSH or a dev container, set it in VS Code's remote settings.